An over-constrained research project, in the terms of the Parameter Fixation Strategy skill from Anthropic's bio-research plugin, is one with too many fixed parameters. The skill gives four warning signs. The project sounds like "Use X to study Y in Z." When one assumption fails, everything fails. The scientist is attached to HOW more than WHAT. A match between technique and application is being forced.